**Q: I'm new to MCP events. If I register a callback URL, what does my endpoint actually receive?**

Under SEP-3415, the Model Context Protocol (MCP) Events Extension (created 2026-10-05, status Final), webhook delivery means that the MCP server sends an HTTP POST to your subscription's callback URL for each event as it occurs. The request has `Content-Type: application/json`, plus signature headers and `X-MCP-Subscription-Id`. The body has five fields: `eventId`, `name`, `timestamp`, `data` and `cursor`.

```json
{
  "eventId": "evt_789",
  "name": "incident.created",
  "timestamp": "2026-02-19T16:00:00Z",
  "data": {
    "incidentId": "INC-1234",
    "title": "Database connection pool exhausted",
    "severity": "P1"
  },
  "cursor": "cursor_xyz"
}
```

`name` is the event type, `data` is the payload, and `cursor` is the position that the client saves so it can resume later. The callback URL is the `https` address registered with `events/subscribe`.